**Our back end is multi-tenant, and I dislike one credential that can charge every customer we have. Any per-tenant option in Linked billing?**

Yes, you can use a separate credential for each customer. In Linked billing, a beta feature of Claude Platform OAuth, only your app's operator service account (a non-human account in your Claude organization) can bill linked customers. A customer's own OAuth access token counts as that account, with a narrower reach: a Claude API request sent with the token can bill that one customer and no other.

For example, a worker that handles Acme's jobs with Acme's access token can charge Acme's Claude organization, while it has no way to charge any of your other linked customers.